**Review comments on a draft usage report built from Claude for Government Analytics**

*Draft: "Cost can be derived from the input and output token columns."*
Please use estimated spend from the **Self-managed tiers** view. It includes input stored or reused through prompt caching, which the input token figure leaves out. A cost worked out from token counts alone comes in too low.

*Draft: "The Claude Desktop row covers everything done in Claude Desktop."*
That row of the **By product** table combines Chat and Cowork activity. Code sessions in Claude Desktop run on Claude Code, so they land in the Claude Code row together with the standalone Claude Code command-line tool. For the models involved, cite the **By model** table, which lists each model used in the window.

*Draft: "Monthly active users is everyone who has a seat."*
The **Active users** section counts distinct people whom Claude answered at least once in the period. Its daily, weekly and monthly periods are fixed.

*Draft: "The Summary file gives the credit balance for the selected window."*
Only its usage totals belong to the window. Credit figures in the **Summary** CSV are always the account's latest, so label them that way.

*Draft: "Top users shows each analyst's Claude Code usage, including what our new transfer used earlier."*
Two corrections apply. Each row in **Top users** merges a person's usage across all products, ranked by tokens, with up to 100 people listed and a note counting the rest. And usage from before a move remains with the organization the person left.